A warehouse-scheduling agent on Claude Haiku 5.5 works out in its thinking why two dock slots conflict but never says so in a reply. After the developer added a custom summarization prompt, that reasoning stopped surviving into later turns.

The cause lies in threshold compaction (Claude Messages API, beta header `compact-2026-01-12`), which replaces older context with a summary. When the `compact_20260112` edit carries custom `instructions` (`Instructions` in C# and Go), these models summarize from the visible conversation alone:

- Claude Fable 5.2 and Claude Fable 5.1
- Claude Mythos 5.2 and Claude Mythos 5.1
- Claude Opus 5.6 and Claude Opus 5.5
- Claude Sonnet 5.6 and Claude Sonnet 5.5
- Claude Haiku 5.5

Details that exist only in earlier thinking blocks never reach the summary. Since the scheduler depends on them, it should keep the default prompt by dropping `instructions` and sending `{"type": "compact_20260112"}`.